**Translating a C# runner call into Go**

*Moving a Claude tool-calling job from C# to Go, line by line. In C# the request comes first and the tools follow. Keep that order?*

Swap them. The beta tool runner takes the tools as the second argument in the Claude C# SDK and as the first argument in the Claude Go SDK. Your C# call has this form:

```csharp
var runner = client.Beta.Messages.ToolRunner(
    new MessageCreateParams { /* Model, MaxTokens, Messages */ },
    [getWeatherTool, calculateSumTool]
);
```

The Go version leads with the tool slice:

```go
runner := client.Beta.Messages.NewToolRunner(
	[]anthropic.BetaTool{getWeather, calculateSum},
	params,
)
```

In the Go call, `params` is an `anthropic.BetaToolRunnerParams` value. The method name changes as well, from `ToolRunner` to `NewToolRunner`.